**I log in to the Claude Console through AWS. How do I get into the Verification Portal? Also, a partner company has no Anthropic org at all, so how would they get in?**

When you sign in to the Claude Console through AWS or Google Cloud, go to the Console's Grants or Programs page (platform.claude.com/settings/grants) and click **Open Verification Portal**. That replaces the usual direct sign-in at portal.anthropic.com.

A company without an Anthropic organization can create a free account in the Verification Portal and select **Company or organization**. After getting in, check the organization name at the bottom of the sidebar before linking a cloud account.